**Q: I'm new to the Code tab in Claude Desktop. When I want Claude to fix one line, I paste it into the chat and type out the line number. Is there a less clumsy way?**

Yes, you can comment directly on the line. Claude Desktop v2.19675.0 (2026-10-01) added comments on lines of an open file in the Code tab's Files pane. Open the file there, then use either method:

- Click the + beside a line.
- Select some text and choose Add comment.

The comment is sent with your next message, so after writing it, send a message in the session for Claude to receive it. For example, comment "this loop skips the last item" on the line, then ask Claude to fix it.